List Plugin Shares is an endpoint in Anthropic's organization Plugins API that concerns member-owned Plugins. It returns the shares that the Plugin's owner has given, ordered with the most recently granted share first. Each share has one of three recipients: every member of the organization, an RBAC Group, or a single member.

```
GET /v1/organizations/plugins/{plugin_id}/shares
```